A three-statement financial model needs a fixed arrangement of line items and a way to prove that its parts reconcile. Standard structures for the income statement, balance sheet and cash flow statement, together with a list of checks such as a cash tie-out and a balance check, serve that purpose in Anthropic's anthropics/financial-services repository. They appear in the formula reference, `references/formulas.md`, inside the 3-statement-model skill of the model-builder agent plugin, where the checks tie the statements to their supporting schedules.